An operations engineer at a travel agency wants his logs to record how each assistant reply ended, so that he can tell finished answers from cut-off ones. The assistant is a Python service that calls Claude on Amazon Bedrock, and he needs to know which labels to expect.

The field to log is the stop reason, available on every response as `response["stopReason"]`. Values that Claude can return include these four:

- `"tool_use"` appears when the model wants to call a tool.
- `"end_turn"` appears when the model has finished generating its response.
- `"max_tokens"` appears when generation hit the output limit.
- `"stop_sequence"` appears when Claude encountered a stop sequence that the developer provided.

Writing this value beside each reply gives him the distinction he wants. Of the four, only `"tool_use"` calls for running tools and sending their results back to Claude.